**Q: I'm cleaning up old Claude Code cloud environments this afternoon. Archiving is harmless and wipes the stored keys, right? Anything to do first?**

Don't count on either. Archiving affects what uses the environment, and stored keys can outlast it. Handle these first:

- **Cloud scheduled tasks**: point any task that uses the environment at another one, because archiving turns those tasks off.
- **Running sessions**: let the ones that use the environment's network secrets (API keys or tokens stored on it) finish, because archiving can end their access.
- **Unwanted secrets**: delete them yourself, since they can stay stored after the archive.
- **CLI default**: if you saved the environment with `/remote-env`, run that command again and pick a different one.